**Entry types in `input_transformations`**

`thinking_dropped` and `thinking_mismatch_allowed` are the two entry types that the beta Messages API currently places in the `input_transformations` response array (enabled by `anthropic-beta: thinking-binding-controls-2026-08-01`). Both have the same three fields: `type` names the kind of entry, `path` locates the block in the request, and `reason` names the binding check that it failed. Further types may be added over time, and a client should ignore any type it does not recognize.

```json
[
  {"type": "thinking_dropped", "path": "messages.1.content.0", "reason": "model_binding_mismatch"},
  {"type": "thinking_mismatch_allowed", "path": "messages.3.content.0", "reason": "prefix_binding_mismatch"}
]
```